**My deployment got paused with `agent_archived_error`, but the agent I scheduled is definitely not archived. What's going on, and how do I recover?**

Check its subagents. In Claude Managed Agents scheduled deployments (beta, header `managed-agents-2026-04-01`), when the deployment's agent has an archived subagent, the next trigger records a failed run with `agent_archived_error` and pauses the deployment. Recovery takes three steps, in order:

1. Update the agent, removing or replacing the archived subagent.
2. Update the deployment, passing the same agent ID in `agent`, which moves it to the agent's latest version.
3. Unpause, with `client.beta.deployments.unpause(deployment.id)` in the Python SDK.

Don't skip the second step. A deployment keeps its agent version even when the agent changes, so fixing the agent alone leaves it on the old version.